Some Claude Enterprise organizations want a copy of conversation transcripts as they happen but have no wish to block anything. Inference hooks, exclusive to those organizations, support this: Anthropic posts each governed request's transcript to the organization's server in a frame, and the server replies with `{"action": "allow"}` no matter what the frame contains. Saving the frame comes after the reply. This design is called archiving with an always-allow server.